Planning a coding club for teenagers, a librarian writes "everyone signs up and uses the starter credits" into week three, when the group will build a trivia bot on the Claude API. She is counting on a complimentary balance arriving with each fresh account.

That step needs rewriting. New Claude API accounts don't include free credits, and the Claude API has no free tier. It has no self-serve trial either. Creating an account therefore leaves nothing to spend until credits are added. The librarian can buy them on the Billing page in the Claude Console, `platform.claude.com/spending/billing`, where the minimum purchase is $5 USD. If she holds a Claude Max, Ultra, or Team plan, she can instead claim the monthly API credits that the plan includes.